An auto repair shop's assistant looks up torque specs, and the shop wants it to consult only the manufacturer's manuals site. So far the developer has written "only use this site" into the instructions, but a platform-level rule would be better.

Claude Managed Agents (beta header `managed-agents-2026-04-01`) has one. The agent toolset, which holds the built-in tools, has a `configs` array with an entry per tool. Put `allowed_domains` on the `web_search` or `web_fetch` entry, and those hosts become the only ones that tool can reach:

```python
{"name": "web_fetch", "allowed_domains": ["docs.example.com"]}
```

If the shop later prefers open access minus a few unreliable sites, `blocked_domains` does the reverse: it names hosts the tool can never reach. Choose one, because a single entry takes either `allowed_domains` or `blocked_domains`, not both.